A text adventure game runs long sessions through the Claude API, sending the conversation history back on each turn. The studio moved its narrator from Claude Haiku 4.5 to Claude Sonnet 4.6 while switching to adaptive thinking (`thinking.type` set to `"adaptive"`), and input token counts in late-game turns came out higher than the visible story explained.

The two models treat past reasoning differently. Thinking blocks are the content blocks that hold Claude's reasoning. Claude Haiku 4.5 strips earlier thinking blocks from the context. Claude 4.6 and later models keep them in the context and bill them as input. In a session with many turns, the narrator's earlier reasoning now counts toward input on Claude Sonnet 4.6.

This default matters when a migration away from extended thinking (`budget_tokens`) also changes models. The studio should redo its per-session estimate with retained thinking blocks counted as input.